The Zoho Show plugin for Claude lists eight slide table tools on its Claude marketplace page. They all carry the prefix `createSdkPresentationSlideTable`, followed by a suffix with only its first letter capitalised, such as Deletecolumns or Setcelltext. The full names read as follows:

```
createSdkPresentationSlideTableDeletecolumns
createSdkPresentationSlideTableDeleterows
createSdkPresentationSlideTableEditcelltext
createSdkPresentationSlideTableInsertcolumns
createSdkPresentationSlideTableInsertrows
createSdkPresentationSlideTableMergecells
createSdkPresentationSlideTableSetcelltext
createSdkPresentationSlideTableUnmergecells
```